# Reference card: response signals and the thread helper's next move

The SDK thread helper drives message threads (beta), which store a conversation so that a continue request sends only new messages. A create request starts a thread with the full conversation. The signals below change what the helper sends next.

**`stop_reason: "refusal"`**
- You receive the response, but the helper doesn't keep the turn.
- Next comes a create request with the conversation from before the refusal plus staged messages. Those are messages added with `thread.append(...)` (C#, Go: `thread.Append(...)`; PHP: `$thread->append(...)`) or supplied at helper creation.
- Send a rephrased message. If a staged message was the cause, start a new thread from the params without it.
- Abandoning a stream after it has shown this stop reason has the same result.

**A `fallback_message` entry in `usage.iterations`** (server-side fallback, on the Claude API)
- The helper keeps the response.
- Next comes a create request with the same `model` and `fallbacks`, sent without waiting for a 404.
- The API stores no fallback turns, so this repeats until the requested model answers.

**`stop_reason: "compaction"`** (compaction at a token threshold, on the Claude API, Claude Platform on AWS and Claude in Microsoft Foundry)
- The next turn gets a 404.
- The helper replays the conversation with the block included, or stops using `thread`.
- The API might not store a replay that has messages ahead of the block. The helper then replays every turn or stops using `thread`.
- To send the summary alone, confirm that the block's `content` is not `null`, then start a new thread from the params with `messages` holding one `assistant` message that contains only the block.
- If `stop_reason` is `"refusal"`, the helper has taken back that call's messages, so put them in your next request.